The `transcript` block of the example `mediaParams` object, the complete Zoom RTMS media configuration in the partner-built Zoom plugin (Anthropic's knowledge-work-plugins repository), has three fields. `content_type: 5` marks the data as TEXT, `src_language: 9` requests English, and `enable_lid: false` turns off Language Identification (LID), which is enabled by default. With these values the transcript language stays fixed to English and is not identified automatically.

```javascript
transcript: {
  content_type: 5,  // TEXT
  src_language: 9,  // English
  enable_lid: false
}
```